Tomás edits a regional food magazine. His photographers think in pictures, his managing editor thinks in dates, and he tracks stories by stage. If an AI agent joins the workflow, he wants people and the agent looking at the same material, in layouts that suit each person.

According to the listing for the Airtable plugin in the Claude plugin marketplace, Airtable combines structured data with "multiplayer visual surfaces" that humans and agents share. The listing names five: grid, kanban, calendar, gallery and timeline. Tomás could point photographers to a gallery, the managing editor to a calendar or timeline, and himself to a kanban board, with a grid as another option. The detail relevant to his question is the sharing: the listing presents these five surfaces as used by both humans and agents.